**My traces from the Anthropic Python SDK show timing and token counts, but I want to read what was actually sent and what Claude said. Is there a switch?**

There is. The default OpenTelemetry content mode, `metadata_only`, leaves prompts and responses out. Set it to `content` on a client:

```python
content_client = anthropic.Anthropic(
    open_telemetry={"traces": {"content_mode": "content"}}
)
```

To apply it to every client, set the environment variable `ANTHROPIC_OPEN_TELEMETRY_TRACES_CONTENT_MODE=content`. Spans then gain `gen_ai.system_instructions`, `gen_ai.input.messages` and `gen_ai.output.messages`.

Prompts and responses often hold user data, and once exported they fall under your backend's retention policy, not Anthropic's. Keep production on `metadata_only` unless your data-handling policy covers exporting prompts. This tracing is in beta, so attribute names can change between versions.